In "Using LLMs to secure source code" (May 2026), Anthropic advises pinning as much as possible in a scanning sandbox: image tags, commit SHAs, dependencies, and build commands. It also suggests caching a local copy so the build requires no network, and making the container durable so multiple testing loops can load it. The guide describes a team whose scan flagged a vulnerability that was a byproduct of the agent downloading an older library version than the deployed one. An engineer caught it by reading the transcript. That team now builds Docker containers with dependencies pinned to match production.